Primary endpoint, sample size per arm, total enrollment target, power and alpha are the sample size results shown in the example summary for the operations and statistics stage of a protocol. Around those results, Claude is instructed to report briefly the intervention name, the protocol version and date, completion status, which sections were generated, the operations file and its size, a DRAFT disclaimer and the next steps. This concise summary ends Step 4 of the clinical-trial-protocol skill in Anthropic's anthropics/life-sciences repository.